**Search terms for a repository that is moving to Claude Models on Google Cloud (Google managed)**

Text search finds much of what has to change when code leaves Claude Models on Google Cloud (Anthropic managed). Install the SDK package that provides the Google managed client first, then work through these searches.

**Client names.** Each match in the middle column gets the name on the right.

| Language | Search for | Replace with |
| --- | --- | --- |
| Python | `AnthropicGoogleCloud` | `AnthropicVertex` |
| C# | `AnthropicGoogleCloudClient` | `AnthropicVertexClient` |
| Go | `googlecloud.NewClient()` | `vertex.WithGoogleAuth()` |
| Java | `GoogleCloudBackend` | `VertexBackend` |
| PHP | `Anthropic\GoogleCloud\Client` | `Anthropic\Vertex\Client` |
| Ruby | `Anthropic::GoogleCloudClient` | `Anthropic::VertexClient` |
| Rust | `google_cloud::Client` | `vertex::Client` |

In Python, renaming is only part of the edit. The old `client = AnthropicGoogleCloud()` becomes `client = AnthropicVertex(project_id=project_id, region=region)`, where `project_id` holds your project ID and `region = "global"` selects the global endpoint. The import becomes `from anthropic import AnthropicVertex`.

**Dated model IDs.** For models earlier than Claude 4.6, the hyphen ahead of the snapshot date turns into `@`. A match on `claude-haiku-4-5-20251001` is rewritten as `claude-haiku-4-5@20251001`.

**`fallbacks`.** Server-side fallback isn't supported on the Google managed offering. Use the client-side fallback pattern.

**Calls to other endpoints.** Flag any use of the Message Batches API, Models API, Admin API, Compliance API, or Usage and Cost API, since none is supported.

**Image and document inputs.** Flag URL sources and Files API references. Neither input source works there.

**`curl`.** A cURL request needs a new URL, new headers, and a new body. Messages API calls made through the SDK client stay as they are, apart from the model IDs above and unsupported features.